`AuthToken` and `ApiKey` are the two `AnthropicClient` properties for passing a credential explicitly in the Anthropic C# SDK. `AuthToken` takes an access token, for example one issued by Workload Identity Federation. `ApiKey` takes a Developer API key for the Claude API. When several credential sources are present, the SDK's credential precedence decides which one wins.

```csharp
using Anthropic;

AnthropicClient client = new() { ApiKey = "my-anthropic-api-key" };
```